**Sorting failed batch requests into "fix" and "resend" piles**

*Python SDK, Message Batches API. Got a pile of `errored` results. Want two lists: ones I need to edit, ones I can resubmit as is. How?*

Branch on the error type, which is nested two levels under the outcome. With `outcome = result.result`, read `outcome.error.error.type`. The value `invalid_request_error` signals a validation error, and that request body has to be corrected before you send it again. Handle every other type as a server error, which you can retry directly.

```python
import anthropic

client = anthropic.Anthropic()
needs_fix, can_resend = [], []

for result in client.messages.batches.results("msgbatch_01HkcTjaV5uDC8jWR4ZsDV8d"):
    outcome = result.result
    if outcome.type == "errored":
        if outcome.error.error.type == "invalid_request_error":
            needs_fix.append(result.custom_id)
        else:
            can_resend.append(result.custom_id)
```

Both lists hold `custom_id` values, the identifiers you gave your requests.